**Q: Offline Claude Desktop on Ubuntu reports damaged files. Fix?**

Check which files are damaged, reinstall the package, and restart the app. In a terminal on the affected device:

```bash
dpkg --verify claude-desktop
sudo apt install --reinstall ./claude-desktop-offline.deb
```

The first command lists the damaged files in the Claude Desktop offline package. For the second, use the `.deb` that matches the version already installed on the device. Restart Claude Desktop when the reinstall finishes.

The reinstall command differs if the device receives the offline package from an apt repository that you host. In that setup you name the package and not a file:

```bash
sudo apt-get install --reinstall claude-desktop
```